**"Not available in this app"**

"Not available in this app" is the message shown in place of the chat when a user blocked by the Mobile app restriction setting (Team and Enterprise plans) opens their organization in a blocked Claude Mobile app. Claude Duet may use different wording. The user stays signed in and can still use a personal account or other organizations. No advance notice is sent, so admins should tell users before turning on a restriction.